Priya has just taken over administration of her company's Claude organization. A colleague set up a place for telemetry to go, and she wants to know what she can do through code with the set of workspaces attached to it.

The Claude API's beta organization endpoints give her three operations for a telemetry destination's workspace list. List Telemetry Destination Workspaces reads the list, Add a Telemetry Destination Workspace puts one workspace on it, and Remove a Telemetry Destination Workspace takes one off.

```
GET    /v1/organizations/telemetry_destinations/{destination_id}/workspaces
POST   /v1/organizations/telemetry_destinations/{destination_id}/workspaces/{workspace_id}
DELETE /v1/organizations/telemetry_destinations/{destination_id}/workspaces/{workspace_id}
```

All three paths contain `destination_id`, so Priya needs the destination's identifier for each call. The add and remove calls also need a `workspace_id`, because each acts on a single workspace.